Finding the remote sessions (Cowork sessions in Anthropic-managed cloud environments) whose transcripts have had activity since a given moment takes two query parameters used together in the Compliance API. The boundary is not exact, since sessions active shortly before the moment may be included as well. Call `GET /v1/compliance/apps/sessions/remote` with `order_by=updated_at`, which the time filter cannot go without, and pass an RFC 3339 timestamp in `updated_at.gte` or `updated_at.gt`, no more than 30 days old on the first page.